A freelance web designer on the Pro plan updated Claude Code and noticed it was no longer starting on Sonnet. She had never picked a model herself, so she wondered whether her account had been switched to a different plan by mistake.

The explanation lies in the update itself. Claude Code 2.1.280, released September 22, 2026, changed the default model on Pro and Team Standard plans from Sonnet to Opus. That brought those two plans in line with Max, Team Premium and Enterprise, whose default was already Opus. The same release made Claude Opus 5.5 (`claude-opus-5-5`) the default Opus model. A colleague on a Team Standard plan would have seen the same switch. Running `claude --version` shows whether the installed version includes the change.